**At what moment does Claude actually read each part of an Agent Skill?**

*Hi! My Skill has a `SKILL.md` plus a few extra files, and I'm trying to picture when each one costs me context. Does it all arrive together?*

It arrives in stages. At startup, only the metadata of every Skill, meaning its name and description, is pre-loaded. Claude reads a Skill's `SKILL.md` only when that Skill becomes relevant, and it reads your extra files only as needed. Not every token in the Skill has an immediate cost, then.

Deferred loading does not make `SKILL.md` free, though. Once Claude loads the file, each of its tokens competes with the conversation history and other context, so the file should still be concise.